**Agent Proxy's allow layers in Claude Tag**

Agent Proxy is the network boundary between a Claude Tag session's sandbox and outside systems. It tests the destination of an outbound request against three allow layers: a credential's allowed websites, an allowed domain entry, and the network access setting of the environment the session runs on. A host that none of the three permits is blocked. Claude then names that host in the Slack thread, which tells an admin exactly what to add. In an Anthropic-hosted environment, GitHub API requests and git operations are not checked against these layers.